Tracing how comparable features were implemented, mapping the architecture and abstractions of one area of the code, and analyzing how a related feature currently works are three ways to learn a project. In Anthropic's Feature Development Plugin, tasks of this kind are handed to agents during Phase 2 of the `/feature-dev` workflow, Codebase Exploration. The agents that receive them are named `code-explorer`.